Canva Design Skills - Automations.app carries the Verified developer tier in the Claude marketplace. Plugins marked Verified come from developers whose identity Anthropic has verified. In this case the developer is Automations.app, which made the plugin, a set of twelve independent Canva design workflows for tasks such as briefs, brand kits, ads and presentations.